A construction-bid assistant is onboarding a contractor with 80 estimators, whose requests pass through two Claude API workspaces. The draft design registers every estimator with Anthropic and adds a registration per workspace.

Both parts overshoot. A user profile, the record that identifies an end customer's traffic, is created once per end customer. The contractor gets a single user profile, and its `uprof_` ID goes on every request made for any of the 80 estimators. A workspace shouldn't get one.

Because a user profile belongs to the whole organization, the contractor's ID works through any workspace in that organization. The exception is a workspace that has a different user profile attached, and that attachment can't be replaced or removed. Letting Anthropic tell individual estimators apart is a separate step, identifying one person within a company, and it doesn't change the count of user profiles.